`bedrock`, `aws`, `vertex`, `google-cloud` and `foundry` are Cargo features (opt-in parts of the `anthropic` crate) that add cloud platform clients to the beta Anthropic Rust SDK. The `bedrock` feature covers Amazon Bedrock, and `aws` covers Claude Platform on AWS. For Claude Models on Google Cloud, `vertex` is the Google managed offering and `google-cloud` is the Anthropic managed one. Microsoft Foundry uses `foundry`. After you enable a feature, import the platform's module from `anthropic::platforms`.

```bash
cargo add anthropic --features foundry
```